**Q: With programmatic tool calling, the script's tool calls run inside the sandbox, so I can drop my tool handler, right?**

Keep it. On the Claude API, the script that the model writes runs in a code execution container, but its calls to your tools come back as `tool_use` blocks, just like direct calls. Your code executes them and answers with `tool_result` blocks. One rule applies: those results must be the whole user message, with no other content alongside them. In Python, with `m` as the response, `history` as the messages list and `list_paid_claims` as your tool function:

```python
results = [
    {"type": "tool_result", "tool_use_id": b.id, "content": list_paid_claims(**b.input)}
    for b in m.content
    if b.type == "tool_use"
]
if results:
    history.append({"role": "user", "content": results})
```